**Design note: MCP tunnel on Helm with an exempt tunnel client**

*Context.* We deploy an MCP tunnel for Claude Enterprise with Helm. Our forward proxy intercepts TLS. We exempt the tunnel client from inspection and use a setup token.

*Images to rebuild.* With this pairing, the forward proxy's certificate authority (CA) goes into `tunnel-gateway` alone. An install with the same exemption, its own certificates, and no setup token would rebuild nothing.

*Inputs.* We verify all three published artifacts, although we rebuild just one:

- `us-docker.pkg.dev/anthropic-public-registry/charts/tunnel@<chart-digest>`
- `us-docker.pkg.dev/anthropic-public-registry/images/tunnel-gateway@<gateway-digest>`
- `us-docker.pkg.dev/anthropic-public-registry/images/tunnel-client@<client-digest>`

*Verification.* Each reference gets two checks with cosign 3 or later, one for the signature and one for the provenance. With `REF` set to one of the references above:

```bash
set -- \
  --certificate-identity-regexp '^https://github\.com/anthropics/(mcp-gateway|tunnel)/\.github/workflows/publish\.yml@refs/heads/main$' \
  --certificate-oidc-issuer https://token.actions.githubusercontent.com
cosign verify "$@" "$REF"
cosign verify-attestation --type slsaprovenance1 "$@" "$REF"
```

Both commands take the same identity and issuer flags. We proceed only when all three references pass.

*Pinning.* After pushing our gateway build, we point the chart at it in `values.yaml`, merging into the existing `gateway` key:

```yaml
gateway:
  image:
    repository: registry.example.corp/tunnel-gateway
    digest: <digest>
```

The repository and digest are those of our pushed image. Should we later inspect all connections and rebuild `tunnel-client`, its `repository` and `digest` go under `tunnel.client.image`, reusing the `tunnel` key.

*Registry access.* We list a pull Secret under `imagePullSecrets` and create it before deploying. The last check is to render the chart and confirm that the gateway image shows our digest.